The find-expert skill belongs to the Glean plugin for Claude and locates subject matter experts on a topic, a technology or an internal system. It does so by combining real expertise signals. Those signals are code contributions, document authorship, and activity in meetings or discussions.